Inside a throwaway container with no mounted volume, Sofia expects nothing sensitive to touch the disk, because the MCP Inspector's web client there reported that it keeps secrets for the session only. Then she runs `mcpdo`, the experimental connection client installed as a separate bin by the Inspector package, and a `secrets.json` file shows up.

That is by design. The web, CLI and TUI clients fall back to the `memory` secret store in such a container, but `mcpdo` never falls back to `memory`. Its commands and its daemon are separate processes, so it uses the file store instead. Since `mcpdo` reads the same secret store variables as the other clients, Sofia can encrypt that file by pointing `MCP_INSPECTOR_SECRET_KEY_FILE` at a generated key. Without a key, the file store is unencrypted.